**Is `inputRequests` on an MCP task an array? What does an entry look like?**

It is an object, with each request stored under its own key. In the example flow of the MCP Tasks Extension proposal SEP-2663 (created 2026-04-27), `inputRequests` appears in a `tasks/get` response when the task's status is `"input_required"`, and each entry has a `method` and `params`:

```json
"inputRequests": {
  "name": {
    "method": "elicitation/create",
    "params": {
      "mode": "form",
      "message": "Please enter your name.",
      "requestedSchema": {
        "type": "object",
        "properties": {
          "name": { "type": "string" }
        },
        "required": ["name"]
      }
    }
  }
}
```

Here the key is `name`, and the request is a form-mode elicitation asking the user for a required string. The client's answer in `tasks/update` uses that same key.